**Q: I'm drafting my first notebook for the Claude Cookbooks. I assume the opening should tell readers what we're building and which SDK pieces we'll use, right?**

No. The cookbook-audit style guide in the anthropics/claude-cookbooks repository asks for the opposite. It says the purpose of an introduction is to frame the notebook around the problem being solved and the value delivered, not the machinery being built. An author has two acceptable starting points, and the guide states the rule in one line: "You can lead with a problem, or a value, but not with the machinery." So the first sentences should describe what is hard for the reader or what they gain by solving it, rather than name the components that the notebook assembles.